A reviewer on a recipe-sharing app's infrastructure repository leaves a comment: this setting points at a Kubernetes Secret that was deleted last week, so remove the dangling reference before the next upgrade breaks.

The suggestion is reasonable in general but wrong for this setting. The line is `certificates.setupTokenSecret` in the values for the Claude Enterprise MCP tunnel chart. It belongs to the **Setup token** certificate option, in which an Owner's token is stored in the `tunnel-setup` Secret so that the setup component can add its certificate authority to the tunnel. Once setup passes, that Secret is deleted on purpose:

```bash
kubectl -n mcp-tunnel delete secret tunnel-setup
```

The `certificates.setupTokenSecret` value stays as it is for that install, because later Helm upgrades and Argo CD syncs work without the Secret. The reviewer's more useful check is whether an Owner revoked the token in claude.ai, since deleting the Secret doesn't do that.